The first question of the day in Mei's internal code assistant always feels sluggish. Her logs show where the time goes: a background process has to launch and get ready before the question can even be sent.

The TypeScript Agent SDK has a function for this, `startup()`. It pre-warms the Claude Code CLI subprocess, meaning that it spawns the process and completes the initialize handshake before any prompt exists. It gives back a `WarmQuery`, a handle that accepts a prompt later and writes it to the process that is already waiting.

With that handle in place, Mei's first query no longer pays for subprocess spawn and initialization inline, because both have already happened. This suits her tool because the session's working directory is known in advance. When that directory isn't known yet, the alpha `prewarm()` function (v0.3.282 or later) is the one to use.